A cleanup script written by Tomasz, a platform engineer at a logistics firm, loops over the memory-reorganizing jobs his team started this week and tries to put each one away. Most calls succeed, but three come back with a 400 error. Those three jobs haven't finished.

The script calls `POST /v1/dreams/{dream_id}/archive` in the Claude API's Dreams API, a research preview. A dream is an asynchronous job that reads a memory store and past sessions and writes a reorganized version of the store. The archive endpoint rejects a dream whose status is `pending` or `running` with a 400 error.

Tomasz can fix this by checking status before archiving. For an unfinished dream he wants gone from the default list, he must cancel it first and archive it afterwards, since `canceled` dreams can be archived, as can `completed` and `failed` ones. The archive step is permanent.